The clinical-note-extract skill in Anthropic's anthropics/healthcare repository lists in its description the kinds of request it is meant for. They include "extract [variables] from this note", "abstract this chart", "pull structured data from these notes" and "what does this note say about [field]". The description also covers larger projects: building a chart-abstraction, registry or cohort dataset from unstructured clinical text.